**When Claude lists two or more of my connected apps for the same request, does the one on top have some partnership deal with Anthropic?**

The top position doesn't come from a deal. When several connected apps (outside services you've linked to Claude) could help with a request, the order you see them in reflects what is likely useful to you. Partnership arrangements don't determine it, and Claude has no sponsored rankings for connected apps.

Suppose you've connected Booking.com and TripAdvisor and ask for help planning a trip. Claude shows both, ordered by likely usefulness to you, and you're free to pick either one regardless of which appears first. Claude then continues with the app you chose.